**Choosing between AWS and Google Cloud for Claude. Any difference in how finely IAM controls workspace access?**

Yes, and it affects how you separate custom Skills. On both platforms the cloud provider's IAM controls who gets into a workspace, but the granularity differs.

With Claude Platform on AWS, an IAM policy can name one specific workspace and either grant or deny access to it.

With Claude Models on Google Cloud (Anthropic managed), an IAM role applies to all workspaces in the Google Cloud project at once. Creating several workspaces in a single project therefore places no limit on who can read, use, or manage the resources in them. If your design relies on one workspace per tenant, review the cloud access rules for your platform first.